**Q: Doesn't Lacuna Research just give Claude a short summary of each paper, with nothing deeper?**

That belief undersells it. According to its Claude marketplace listing, the Lacuna Research connector lets Claude read four things for a paper: its summary, its figures, its full text and its related papers. The summary is the quick overview, but the full text and the figures are readable as well, so Claude isn't limited to a condensed version. Related papers give Claude a way to move from one paper to neighboring work in Lacuna's knowledge graph of machine learning and AI research.